The iOS Simulator pane, which shows an app running in Apple's iOS Simulator next to the conversation, is in public beta in Claude Code Desktop on macOS. Five plans include it: Pro, Max, Ultra, Team, and Enterprise. There are two exceptions. Enterprise organizations that have a HIPAA configuration enabled don't get the pane, and it isn't available to anyone who uses a third-party provider.